Detecting anomalies that may indicate a compromised or malfunctioning AI agent requires a baseline of its behavior. An organization can define the expected patterns by hand, have the baseline learned automatically from normal operations, or refine it continuously while detecting drift. Those three approaches are, in that order, the Foundation, Enterprise and Advanced tiers of baseline establishment in Anthropic's Zero Trust for AI agents guide.